When a company wants Claude to follow its own procedures, or an individual wants Claude to work in the way that they personally prefer, the feature to build is a custom skill. Writing code is optional. A few lines of instructions are enough for a simple case, while a demanding workflow can grow into a package of several files with executable code. Whatever the size, code execution has to be enabled for Claude to use it.